**A linter that starts on Mac and fails on Windows**

Arjun's Claude Code plugin launches eslint after edits. It works for colleagues on macOS, but on Windows laptops the linter never starts.

His command hook sets `args`, so it runs in exec form: Claude Code spawns `command` directly with no shell. On Windows, `command` must then resolve to a real executable such as a `.exe`. The `.cmd` and `.bat` shims that npm, npx, eslint, and other tools install in `node_modules/.bin` are not executables and can't be spawned without a shell.

One fix is to invoke the underlying script with `node`. This pattern works on every platform, because `node.exe` is a real binary:

```json
{
  "type": "command",
  "command": "node",
  "args": ["${CLAUDE_PLUGIN_ROOT}/node_modules/eslint/bin/eslint.js"]
}
```

The other fix is shell form: omit `args`, and the shell can run a `.cmd` or `.bat` shim by name.